**My team always asks how a bond book splits by sector and credit rating. Can the LSEG plugin's review show that, and where would the data come from?**

It can. The `/review-fi-portfolio` command in the LSEG Financial Analytics Plugin, part of Anthropic's anthropics/financial-services repository, has a reference data step for this purpose. It instructs Claude to call `yieldbook_bond_reference` for each bond and extract seven attributes: security type, sector, ratings, coupon type, call features, issuer and country. Claude is then told to build composition breakdowns along four lines, which are sector, rating, maturity bucket and currency. A maturity bucket groups bonds that mature within a similar range of time. These breakdowns appear in the final report.